**`block_ms` on Poll for Work**

`block_ms` is an optional numeric query parameter of the Claude API's beta Poll for Work endpoint, `GET /v1/environments/{environment_id}/work/poll`, which long polls the work queue of a self-hosted sandbox environment. The parameter sets how long the request waits for work to arrive before returning. Its value is in milliseconds and must fall between 1 and 999. When `block_ms` is left out, the poll is non-blocking and returns immediately if no work is available. The pre-built environment worker in the SDKs and CLI calls this endpoint automatically.